**Q: I work in very large repositories and I'm curious about long autonomous runs. Has Anthropic reported Claude Code doing a hard task in a codebase with millions of lines?**

It has. According to Anthropic's January 21, 2026 article, "Eight trends defining how software gets built in 2026," engineers at Rakuten tested Claude Code on a complex technical task: implementing an activation vector extraction method in vLLM. Anthropic gave the size of the vLLM codebase as 12.5 million lines. Claude Code finished the job in seven hours of autonomous work and achieved 99.9% numerical accuracy. Anthropic offered the Rakuten test as one example of organizations balancing agent autonomy with human oversight.